A crossword-construction tool saw that its Claude model reports reasoning support and took this to cover every style of reasoning setting. One of the styles it planned to offer turned out not to be available.

In the Claude Models API, `capabilities.thinking` and `capabilities.effort` each have a top-level `supported` flag with finer flags beneath. `thinking.types` holds `enabled` and `adaptive`, while `effort` holds `low`, `medium`, `high` and `max`. A true value at the top does not promise every variant. Claude Opus 4.8 (`claude-opus-4-8`) reports:

```json
"thinking": {"supported": true, "types": {"enabled": {"supported": false}, "adaptive": {"supported": true}}}
```

The tool should test the exact variant it intends to use, as in this Python SDK check:

```python
m = client.models.retrieve("claude-opus-4-8")
if caps := m.capabilities:
    caps.thinking.types.enabled.supported   # False
    caps.effort.max.supported               # True
```